`claude_plugin_archive_accessed` is the Claude Compliance API activity type for the download of a version archive of a member-owned plugin, an archive that contains that member's own files. It is listed by `GET /v1/compliance/activities` and is a different type from `claude_plugin_downloaded`, which concerns the served version being fetched to install or update a plugin in a member's Claude app.

```
GET /v1/compliance/activities?activity_types[]=claude_plugin_archive_accessed
```